# CONTRIBUTING: Editing the Managed Agents Definitions in This Repository

Our Claude Managed Agents resources are files, synced with the `ant` CLI command `ant apply` (`ant` 2.18.0 or later).

## Layout

| Path | Structured part | Markdown body |
|---|---|---|
| `agents/<name>.md` | `name`, `model`, `tools`, `mcp_servers`, `skills` | System prompt |
| `environments/<name>.yaml` | Sandbox definition | None |
| `deployments/<name>.md` (scheduled agents only) | `schedule`, `async_tools` and the rest of the create body | Kickoff, sent as `user.message` |

Two layout rules come up in review. An agent that reuses a sandbox gets no environment file, because applying one creates a second environment, so reference the existing `env_...` ID. A deployment with an Outcome kickoff declares `initial_events` in frontmatter and has an empty body, and combining the two is not allowed.

## Signing in

Use `ant auth login` normally. On Claude Platform on AWS, set `AWS_REGION` and `ANTHROPIC_AWS_WORKSPACE_ID` in its place. On Claude Models on Google Cloud (Anthropic managed), install the latest `ant` and follow that platform's own setup steps instead.

## Applying a change

```sh
ant apply --dry-run -v agents/digest.md deployments/digest.md
ant apply agents/digest.md deployments/digest.md
```

- Attach the dry-run output to your pull request. It lists every field of the plan and has no side effects.
- Spell out each file. With `.` or a folder, `ant apply` walks the tree and also creates lookalike resources, such as a Claude Code plugin's `agents/*.md` and `skills/*/SKILL.md`.
- Stop and ask when the plan touches something you did not write.
- Coding agents working here have no terminal, so `ant apply` prints the plan and exits for them. They add `--yes` only after the user approves the plan, and they never add `--force` or `--prune` unprompted.